**Plan usage dropping quickly with parallel threads**

A Claude user who notices their plan's usage going down faster than usual may have several threads running at the same time. Parallel cloud threads are how the new version of Claude projects, currently in beta, carries out work. That work counts against the plan's usage just as other Claude activity does, and more simultaneous threads spend it more quickly.